The vault at a ski resort operator pushes credentials into the cluster automatically. After the credential for Claude's access to lift-status tools leaked, a junior engineer began drafting a brand-new Secret and wondered how the running pods would pick up the change.

For a Claude Enterprise MCP tunnel on Helm where a secrets tool writes the connect token, no new Secret is needed. Keep the existing one. Have the tool write the new token that the Owner created, and confirm that the Secret holds it. The leaked token must never be written back.

The pods then need a restart. Change `tunnel.tokenVersion` in `values.yaml` to any new value and apply the change. Wait until no old pod is left and each new pod is Ready, which on Helm means connected to Anthropic. Switching to a new Secret is the path only for installs where you store the token yourself.